**zoom-rtms as an alternative to a visible bot**

`zoom-rtms` is one of the skills named in the meeting-bots guide of the Zoom plugin, a partner-built Claude plugin for Zoom integrations. The guide describes it as the alternative "when you need invisible media access instead of a visible participant bot." This sets it apart from `meeting-sdk/linux`, the skill for bots built on the Zoom Meeting SDK for Linux, whose bots enter the meeting as visible participants.